Before anyone judges whether entries are actually privileged, the log itself has to be complete. It needs a date, an author, every recipient including CC and BCC, a document type, the privilege asserted (attorney-client, work product or both), and a description that allows assessment while disclosing nothing privileged. Gaps get flagged so they can be filled ahead of substantive review. This format check is the first workflow step in Anthropic's privilege-log-review skill, which ships in the claude-for-legal litigation-legal plugin.